**Q: We've hardened the hosts, the proxy and the MCP servers. Is there a human-access gap we're missing with our Claude Platform tunnel?**

Look at who can sign in to the Claude Console and under what rules. MCP tunnels (a research preview on Claude Platform), federation rules and service accounts are all managed there, so the admins with Console access to them can alter your setup without touching any host you hardened.

The recommended step is to enable single sign-on (SSO) for your organization. With SSO on, your identity provider's session controls are enforced on the admins who can change those three things. It is an organization-level measure, separate from stack-level hardening such as `upstream.allowed_ips` on the proxy or OAuth on each MCP server.